**How to brief the analyzer subagent in an eval hill-climb**

In a hill-climbing loop for a Claude-powered app, the analyzer is a subagent that reads transcripts from the train split (the cases open to study) and proposes the round's change. Build its prompt in three parts.

**Supply the inputs.** Include the artifact being iterated on, the train-split rows of `results.jsonl` with each case's complete `grade` dict, and the matching transcripts. State the target metric and whether higher or lower is better, the guardrail metrics that must not regress, the off-limits list, and the noise floor, which is the size of chance movement on that metric. Forbid any reference to test cases.

**Define the job.** Wording along these lines works:

```text
Find the cases doing worst on <metric>, plus a couple doing best
for contrast. Name the single behavior that most often costs it,
and propose one concrete change as a unified diff; every hunk must
serve that one behavior. The noise floor on <metric> is about <±X>:
if a full fix would still land inside it, say so instead of
proposing a change.
```

Also ask how many cases show the behavior and how much of the metric it costs across them.

**Require checkable evidence.** For each trace it cites, the analyzer quotes the relevant lines verbatim and appends the trace path, `<vN>/traces/<case_id>_rep<k>.json`. When the full viewer built `report.html`, it adds the deep link `report.html#tab=transcript&ex=<case_id>&cmp=<vN>&rrep=<k>`, which lets the user open that exact rep (one repeated run of a case) with a click.

Finally, tell the analyzer it may switch levers. Particularly in early rounds, a proposal to change a tool description or an API parameter, instead of rephrasing the same sentence again, can justify a round by showing where the headroom lies.